**Q: Typed `/claude please review` like a slash command. No reply. Tried `@claude-bot` too. What does it want?**

It wants `@claude`, written as a complete word. The Claude Code GitHub Action ignores both of your attempts: `/claude` has the wrong prefix, and in `@claude-bot` the `@claude` isn't a complete word. A comment such as "@claude please review" has the right form.

The text that Claude responds to is called the trigger phrase, and `@claude` is its default value. To use something else, set the optional `trigger_phrase` input:

```yaml
- uses: anthropics/claude-code-action@v1
  with:
    anthropic_api_key: ${{ secrets.ANTHROPIC_API_KEY }}
    trigger_phrase: "@helper"
```